Board reporting, D&O (directors and officers) constraints and public-company disclosure gating are investor-driven overlays that can affect how a company calibrates risk. Anthropic's product-legal plugin has Claude ask whether any such overlays exist, alongside a question on where the company stands: pre-seed, Series A-D, pre-IPO, post-IPO / public, PE-owned, or something else. Both belong to Part 1, "The company," of the `cold-start-interview` skill in the anthropics/claude-for-legal repository.